**Writing a rollout checklist for customer-managed keys. Which organization-level switches must be in place first?**

Put three items on the list before anyone adds a customer-managed encryption key (CMEK) through the Admin API on Claude Platform:

- CMEK is turned on for the organization.
- The Compliance API is on.
- Anthropic has approved the organization for Access Transparency.

The last item is an approval that comes from Anthropic. Beyond these organization-level conditions, the person who runs the calls also needs an access token with the `org:admin` scope, a key already created in AWS KMS, Google Cloud KMS, or Azure Key Vault, and a workspace that retains data.